**Self-hosted sandboxes for Claude Managed Agents: announcement**

Self-hosted sandboxes are a Claude Managed Agents feature for tool execution that Anthropic announced on May 19, 2026. The announcement was titled "Self-hosted sandboxes for tool execution in Claude Managed Agents." At release the feature was in public beta, and its listed account type was API. It lets an agent run its tools in a sandbox that the customer controls.